**LiteLLM `config.yaml` for Okta tokens from Claude Desktop**

LiteLLM's JWT settings let a LiteLLM gateway validate the Okta tokens that Claude Desktop sends under single sign-on. This setup requires a LiteLLM Enterprise license, a database, and a master key. Merge the following into `config.yaml`, replacing `YOUR_ORG` and `YOUR_CLIENT_ID`:

```yaml
environment_variables:
  JWT_PUBLIC_KEY_URL: https://YOUR_ORG.okta.com/oauth2/v1/keys
  JWT_AUDIENCE: YOUR_CLIENT_ID
  JWT_ISSUER: https://YOUR_ORG.okta.com

general_settings:
  enable_jwt_auth: true
  litellm_jwtauth:
    user_id_jwt_field: sub
    enforce_rbac: true
```

The three environment variables give the JWKS URL, audience, and issuer. Don't drop `JWT_AUDIENCE`; it is required. With `enforce_rbac: true`, LiteLLM refuses a token that doesn't identify a user.